**Q: Are there shortcuts in the research-agent demo for things like checking a claim or sizing up a competitor?**

Yes. The Multi-Agent Research System in `anthropics/claude-agent-sdk-demos` provides five slash commands, which are commands that begin with `/`:

- `/research <topic>` starts focused research on any topic.
- `/competitive-analysis <company>` analyzes companies or products.
- `/market-trends <industry>` researches industry trends.
- `/fact-check <claim>` verifies claims and statements.
- `/summarize` summarizes all current research findings.

For your two cases, use `/fact-check` followed by the claim, and `/competitive-analysis` followed by the company, as in `/competitive-analysis Tesla`. Four of the commands take an argument in place of the bracketed word, while `/summarize` is typed on its own.